A freelance web developer clones many client repositories and has turned hooks off in his personal Claude Code settings. He wonders whether a client's checked-in settings file can switch them back on.

Since Claude Code 2.1.353, his choice prevails. Three values in user settings now win over a project's `.claude/settings.json`:

- `disableAllHooks`
- `disableSkillShellExecution`
- `"skipWebFetchPreflight": false`

There is one limit. These user settings do not win over `settings.local.json`. So if hooks seem to be back on in a particular project despite his `disableAllHooks`, `settings.local.json` is the file to check, and the project's `.claude/settings.json` is not the cause.